A farm-weather briefing service reads its settings from environment variables, and after a refactor every Claude API call fails with HTTP 400. The outgoing body contains this field:

```json
{"max_tokens": "1024"}
```

The quotes are the bug: the value is a string where an integer is expected. An invalid parameter type is one of the causes of 400 `invalid_request_error` in the Claude API. Converting the setting to a number, so the field reads `"max_tokens": 1024`, fixes it.

The same status and error type appear for other structural problems. Malformed JSON in the request body triggers it. So does leaving out a required parameter, which means `model`, `max_tokens` or `messages`, and so does a `messages` array with nothing in it. A 400 is not retryable, so the request itself has to change before it is sent again.